Agents that respond as if they had spent years at a firm, going beyond simply answering questions, are the outcome claimed in one Claude marketplace listing aimed at professional services firms. The listing credits that shift to live relationship scores, engagement trends and network paths, which it names as what powers the product. The claim is Introhive's, and the product it describes is the Introhive MCP Server.